`clearance`, the trademark first-pass skill in Anthropic's IP Counsel plugin (`ip-legal`, in the anthropics/claude-for-legal repository), is meant for three situations. The first is when a new mark is proposed. The second is when someone asks whether a mark is available or asks for a knockout search, meaning a preliminary screen of the mark. The third is when likelihood-of-confusion factors are being assessed ahead of a full professional search. In each case it returns flags rather than a clearance opinion.